# The web-fetch subagent in Claude Code

A subagent is a helper that handles a task in its own context window. Claude Code ships with one named `web-fetch`, whose job is to read web pages for Claude. The exchange has two halves. Claude calls the Agent tool and hands `web-fetch` a URL together with a question about the page. The subagent then calls the WebFetch tool, reads the page, and sends its answer back to Claude.

Two conditions allow a session to use the subagent: sign-in with a claude.ai account, and Claude Code v2.1.287 or later. A session without the subagent can still fetch pages. In that case Claude calls WebFetch itself, and the page is read by the model that Claude Code uses for background tasks.

Several setups leave the subagent off, among them these three:

* The user has turned it off.
* The session connects through an LLM gateway on Claude Code v2.1.330 or later.
* Claude Code doesn't fetch feature flags, as happens on Amazon Bedrock or with `DISABLE_TELEMETRY` set.

The subagent's model is chosen separately from the conversation's. Its default is whichever model the `haiku` model alias points to. That model is sometimes out of reach, for instance when the `availableModels` allowlist omits it, and the subagent then runs on the same model as the conversation that started it. Anyone who wants to pick the model directly does so by running every subagent on one model.